**Q: I've written marketing email for years. What spec does Anthropic's canva-creator skill hold its email drafts to?**

In the canva-creator skill of the small-business plugin, Claude writes the entire email without Canva. The subject is at most 50 characters, specific and not clickbait; the skill's example is that "Spring projects are booking up" beats "Don't miss out!" The preheader is at most 90 characters and complements the subject without repeating it. The body is plain prose of 100-250 words: an opening line that earns the read, 1-2 paragraphs of substance, a single clear CTA (call to action) and a sign-off. Drafts appear in this layout:

```
Subject: <subject line>
Preheader: <preheader text>

<body text>
```